**My understanding is that adding the Kowalah plugin to Claude is all it takes for my whole marketing team to share one playbook. Have I got that right?**

Not quite, because the listing attaches a condition. Kowalah's page in the Claude marketplace ties the shared setup to having a Kowalah account: "With a Kowalah account, the team's context, processes and goals sit in one place, so everyone works from the same playbook." The account is therefore what the listing credits with keeping those three things, context, processes and goals, together for the team.